**Verifying AI output when the work matters**

Specific numbers, dates and citations in an AI's response deserve a second check, since an assistant like Claude can still produce hallucinations, meaning invented content that looks correct. Anthropic recommends skepticism, along with follow-up questions whenever part of an answer seems off. Where the work is critical, the step to take is comparing the AI's answer against trusted sources, which is called cross-referencing.